A rotation student proposes sorting the lab's designed miniproteins by predicted stability and keeping the top five. Item B6 of Anthropic's binder-gauntlet skill advises against using stability that way. De novo miniproteins are typically hyperstable, with a melting temperature (Tm) > 70–90 °C, so the skill treats its stability proxies as a sanity check, not a ranking.

The proxies are monomer pLDDT (predictor confidence for the binder folded alone), design-vs-refold RMSD, log-likelihood from an inverse-folding or language model, and a sanity review of helix capping and buried polar groups.

The neighbouring item, B7, measures designability. It reports sequence recovery of the designed backbone by an inverse-folding model, which proposes sequences for a given backbone, and how many alternative sequences refold to that backbone. B7 is among the cheap checks that the skill runs on the shortlist at each design round.